**Defining "done" for a Claude Tag approval follow-up**

A Claude Tag approval follow-up is a Slack request asking `@Claude` to chase an item, such as a contract, design review or pull request, until it closes. The prompt should define what "done" includes. For a design review, that can be a closing sentence like `Done means approved, not just commented on.` That wording separates an actual approval from a reviewer merely leaving comments.